# Questions and answers: finding the right Claude Code surface

**I installed the Claude Code plugin in PyCharm. Is anything else needed?**
Yes. The JetBrains plugin depends on the Claude Code CLI, and that CLI is a separate install. You also need to restart the IDE after adding the plugin from the JetBrains Marketplace. The same holds for IntelliJ IDEA, WebStorm, and other JetBrains IDEs, where the plugin gives you interactive diff viewing and selection context sharing.

**My editor is Cursor. Can I use the Claude Code extension?**
You can. The VS Code extension, identified as `anthropic.claude-code`, is installable in Cursor as well. It brings inline diffs, @-mentions, plan review, and conversation history into the editor.

**The extension is installed in VS Code. How do I open it?**
Press `Cmd+Shift+P` or `Ctrl+Shift+P` to bring up the Command Palette, type "Claude Code", and choose **Open in New Tab**. If you still have to install it, search for "Claude Code" in the Extensions view, which opens with `Cmd+Shift+X` on Mac and `Ctrl+Shift+X` on Windows or Linux.

**The repository isn't on my machine. What should I use?**
Use Claude Code on the web at claude.ai/code, which needs no local setup. It works in desktop browsers and in the Claude app for iOS and Android, and it also suits long-running or parallel tasks.

**I have a longer body of work with many parallel sessions. Do I have to manage them myself?**
No. In Claude Code on the web, create a project, and Claude coordinates the parallel sessions for you.